After decorating a Python function with `@beta_tool`, the next question is where to hand it over. In the Anthropic Python SDK the decorated function itself is listed under `tools`, alongside `max_tokens`, `model` and `messages`. The method that accepts it and handles tool calls automatically is the tool runner, found in the beta namespace at `client.beta.messages.tool_runner`.

```python
# client is an Anthropic() client; get_weather is decorated with @beta_tool
runner = client.beta.messages.tool_runner(
    model="claude-opus-5-6",
    max_tokens=1024,
    messages=[{"role": "user", "content": "Is it sunny in San Francisco?"}],
    tools=[get_weather],
)
```